**Q: Could someone show the Python call for November's cost per claude.ai project and cost code?**

With the Anthropic Python SDK, call the beta cost endpoint of the Usage and Cost Analytics API and group by both project and project tag:

```python
client = anthropic.Anthropic()

rows = client.beta.organization.analytics.cost.list(
    starting_at="2026-11-01T00:00:00Z",
    ending_at="2026-12-01T00:00:00Z",
    group_by=["claude_project_id", "tags.claude_project[cost_code]"],
    limit=1000,
)
```

Put your Analytics API key, with the `read:analytics` scope, in the `ANTHROPIC_API_KEY` environment variable, where the client picks it up. Swap `cost_code` for your own tag key, but leave `claude_project` exactly as it is. A different month needs both dates changed. This report works only for Claude Enterprise organizations, and you should use the latest SDK.